**Mod (Claude Code)**

A mod is a kind of Claude Code plugin, a plugin being an extension packaged as a single installable unit. What sets a mod apart is that it changes how Claude Code looks and behaves, for example by adding a pane beside the conversation. A mod is made of event handlers written in JavaScript or TypeScript.